**Five independent checks on an SEC filing analyst agent**

Five questions decide how a filing analyst agent is graded in Anthropic's Research Desk workshop: whether the scorecard was delivered, whether the numbers are grounded, whether the risk work is comparative, whether a memory note was written, and whether uncertainty was reported honestly. Each is judged on its own against the analyst's deliverables. The desk sends out one such analyst for every ticker to read SEC filings. These criteria make up the outcome rubric headed "Rubric: filing analysis for {ticker}", stored as `research-desk/prompts/analyze_rubric.md` in the anthropics/cwc-workshops repository, which holds it as workshop sample code that is not maintained.